To find out which workspace a Claude API request resolved to, a developer can look at the headers of the response. Anthropic's changelog entry dated August 11, 2026 states that Claude API responses carry a header naming that workspace. The header is called `anthropic-workspace-id`.